A platform engineer at a logistics firm is planning an internal tool for the firm's Claude Console organization. The firm is moving offices, so the network addresses that it permits will need updating. Before he commits time, he has two questions: what can he do to that list from code, and how settled is the interface?

Anthropic's IP Allowlist API, announced on Dec 9, 2026, covers this job. It lets an organization do two things with its IP allowlist, the list of permitted IP addresses, through the Admin API: read it and replace it. For the office move, his tool could read the current list and then replace it with an updated one.

Two conditions apply to his plan. The API is in beta for eligible Claude Enterprise and Claude Console organizations, so it depends on his firm being eligible. Anthropic also says that the API may change during the beta.